**Approved** with **Finish setup** and **You're approved** with **Set up organizations** are different outcomes on the Enterprise Frontier Safeguards (EFS, beta) application page in Anthropic's Verification Portal. The first sends you on to the Finish setup step. The second signals that the EFS terms aren't open to your company, and getting EFS requires clicking **Contact support**. Where Legacy zero data retention applies, the second outcome still lets you obtain the data retention exemption, which permits supported Covered Models under Legacy ZDR, during Finish setup.